**Symmetric or asymmetric? I'm at the KMS create-key step for an EFS bucket I'm building myself and don't want to guess.**

Symmetric. For Enterprise Frontier Safeguards (EFS, in beta) customer-owned storage on Amazon S3, match the key in the CloudFormation template from the Claude Console's **Connect storage** dialog. Make it single-region, turn rotation on, and create it in the same AWS account and region as the bucket.

Copy the template's key policy as well. It does two jobs: your account gets to administer the key, and Amazon S3 is allowed to call `kms:GenerateDataKey` for this account and this bucket, which lets S3 Inventory deliver its daily reports. Compare the policy and settings with the template yourself, since the dialog's **Test setup** check doesn't inspect them.